**Why the last verified-domain tenant administrator can't be removed**

An attempt to remove a Claude for Government tenant administrator fails when that person is the only remaining one with an address at a verified domain and the tenant has single sign-on connected. A related rule covers setup: a tenant with no such administrator doesn't meet the requirement for its first connection. Both rules came with the change that release 2026.11.19.1 made to connecting single sign-on.